An internal dashboard at a property management firm reports exactly 20 saved documents, although Greta, who maintains it, knows the agent has written far more. Her code makes one request and stops there.

List Memories, the beta Claude API endpoint that lists the memories (text documents) in a memory store, is paginated, and 20 is its default page size. The first request omits the `page` query parameter. Each response carries `next_page`, and Greta passes that value as `page` to fetch the following page:

```bash
curl -G "https://api.anthropic.com/v1/memory_stores/$MEMORY_STORE_ID/memories" \
    --data-urlencode "page=page_MjAyNS0wNS0xNFQwMDowMDowMFo=" \
    -H 'anthropic-version: 2026-10-21' \
    -H 'anthropic-beta: agent-memory-2026-07-22' \
    -H "Authorization: Bearer $ANTHROPIC_API_KEY"
```

She repeats the call with each new `next_page` value. Once `next_page` is `null`, no more results remain and her loop ends.